Programmatic tool calling is limited to select Claude models, and the list is published per platform. The feature lets Claude call your tools from code running in a code execution container. Through the Messages API, the Claude API lists 19 models for it and Claude Platform on AWS lists 15. Claude Models on Google Cloud (Anthropic managed) and Microsoft Foundry (hosted on Anthropic) list 18 each. The differences among these lists come from the Claude Mythos models.